Clouds over green hills, solid gray rectangles, lorem-ipsum or default template text, and the wrong product or brand all signal an unfilled slot or a wrong asset in an exported Canva design. Claude is told to catch these by looking at the image, correct the `asset.id` (the uploaded photo's Canva identifier), and regenerate that single candidate rather than the whole calendar row. A second failure goes to the owner, who can skip it, use a simpler template for just that candidate, or try once more with another photo. The check belongs to canva-creator, in Anthropic's small-business plugin.